A non-intercepting forward proxy, one that leaves TLS alone, adds little to a Claude Enterprise MCP tunnel deployment: set the proxy's address, configure the proxy, and continue deploying. Building images for TLS interception brings a longer list of prerequisites. That work calls for Docker, cosign 3 or later, a container registry, your choice of certificate option, and your network team's copy of the forward proxy's root certificate authority (CA) certificate.